**Trade-off table: read once, or read and review**

When a Claude Managed Agents (beta) agent with dynamic workflows handles a batch of items, its `system` prompt can ask for one of two run shapes. A run is the multi-agent execution of a workflow that the agent writes.

| | Parallel read, then combine | Parallel read, plus review of every item |
|---|---|---|
| Gain | Speed and coverage | Higher quality as well |
| Extra agents | None | Roughly one more per item |
| Suits | Jobs the user wants cheap or fast | Reviews, audits, research, or a user who stresses accuracy or completeness |

The right-hand column comes from a prompt line like this one, adapted to the domain:

```text
In a run, use one agent per contract. Then have a second agent review every contract, not only the flagged ones, and look for what the first one missed. Anything that fails review is redone and reviewed again.
```

Three constraints apply to the choice.

*Tokens.* All agents in a run consume tokens, so reviewers are a real expense. The same reasoning rules out a prompt such as "always use a workflow run": a task should get a run only when it needs one.

*Size.* A run has a limit of 1,000. With a reader and a reviewer per item, plus redone work, a batch can approach that number quickly. If a job with reviews could exceed it, instruct the workflow to give every agent several items.

*Scope.* The table is about the items inside a run. An agent that answers questions one at a time, such as a support or tutoring agent, gets no added checkers or second passes, however much accuracy matters. If a user explicitly asks for a checker, it is built.